`file/claude` is a file exporter entry in an OpenTelemetry Collector configuration that writes logs from Claude Desktop on third-party (3P) to `/var/log/claude-otlp/logs.jsonl`:

```yaml
exporters:
  file/claude:
    path: /var/log/claude-otlp/logs.jsonl
    # Without rotation, the collector empties the file each time it starts.
    rotation:
      max_megabytes: 100  # start a new file at this size
      max_backups: 0      # no limit on the number of earlier files
      max_days: <days>    # delete earlier files after this many days
service:
  pipelines:
    logs:
      receivers: [otlp]
      exporters: [file/claude]  # plus your existing exporters
```

Replace `<days>` with the number of days to keep earlier files, and list your existing exporters beside `file/claude`. Because the records identify users and can hold content, open the folder only to the collector's account and the people who analyze the files.